Early in a chat, a café owner tells a menu-design assistant that prices must stay unchanged and that drafts belong in a particular folder. Later the lead agent asks a helper to "rewrite the dessert descriptions", and the helper returns loose text with new prices.

The helper never saw those instructions. In a Claude Managed Agents multiagent session (beta), each subagent runs in its own thread, a context-isolated conversation, and sees none of the coordinator's conversation. Agents share the container and filesystem, not their history. Every delegated task has to carry the paths, constraints and report format the subagent needs, and the coordinator's `system` prompt should demand that.

A complete task reads: "Rewrite the descriptions in `menus/desserts.md`. Leave all prices as they are. Save the result to `/mnt/session/outputs/desserts.md`. Report the saved path and a list of the items you changed."